**Reaching a remote host through another machine**

Some development servers are reached over SSH by way of an intermediate machine. Claude Desktop on third-party (3P), from version 1.40609.0, supports SSH remote sessions that run the Claude Code engine on a remote server, and it applies the host's entry from the device's `~/.ssh/config` when it connects. For setups with an intermediate machine in the path, administrators have the option to allow jump hosts.